**A batch that ends with `switch_tab`**

When a turn's final call is `switch_tab`, a volunteered screenshot cannot go on that result, which must be a lone `browser_state` block. Place it on the latest result from a member other than `new_tab`, `switch_tab`, `close_tab` or `list_tabs`. Volunteering a screenshot or accessibility tree this way saves a round trip in the Claude API's browser use tool (`browser_toolset_20260801`). Per-call screenshots are unnecessary, as a supported model like `claude-sonnet-5-6` usually ends a multi-call turn with an observation call: `screenshot`, `read_page` or `get_page_text`.